nano-banana-2 is the image model the QuickDesign skill uses to make a state-matched reference image for a single video segment. The skill calls for one when a segment needs a significant state change that the source reference image contradicts, such as glasses off where the source has them on, or hands holding up a product where the source has them at the sides. Each edit costs about 24 credits at 2K. The skill warns that skipping it lets the action description lose to the reference image, and the break in state is visible at the cut.